**Turning a finished course into this week's work**

A restaurant owner has reached the last lesson of an online course about AI and fears the usual outcome: interesting ideas, unchanged habits. He uses AI for supplier emails, menu wording and staff schedules, and wants something to act on.

The closing exercise of Claude Academy's AI Capabilities and Limitations course, titled "Your Commitment", is built for that moment. It runs as follows:

1. Return to the task list written in Lesson 1.
2. For every task, jot a quick gut-read of where it lands on the continuum, or range, of each of the four AI properties taught in the course.
3. Note which mitigations the task might need.
4. Pick one task and one change to make this week.
5. Write that change down.

The owner would assess all of his listed tasks but commit to just one change, for example on the schedules.